Before building on the beta Safety Cases API, a developer may ask what governs its use. The answer is the agreement between the customer and Anthropic, which can be the Service Specific Terms, the Commercial Terms of Service, or the Internal use only terms, among others. Those agreements are the basis on which Enterprise Frontier Safeguards is made available, and Enterprise Frontier Safeguards has not left beta.